Product performance is one of five views in the growth-pulse skill of Anthropic's small-business plugin. Under the heading "Top and bottom", the skill's thresholds file gives Claude two instructions rather than color cutoffs. Claude is told to always name the top 3 and bottom 3 products by revenue, and to flag any product whose revenue moved more than 25% in either direction.